**Vendor offers both an OAuth flow and a permanent API token. Which goes in the vault?**

*The permanent token looks quicker to set up for our agent's MCP connection. Since Terraform won't store it in state anyway, is there a recommended pick?*

Go with OAuth. When a service supports OAuth, the preferred vault credential in the Anthropic Terraform provider (beta) is an `mcp_oauth` credential with a refresh token, ahead of a long-lived static token. You're right that state doesn't decide the question: the secret arguments of `anthropic_beta_vault_credential` are write-only, so Terraform sends them to the API without keeping them in state or plans. The preference applies only where the service supports OAuth. Whichever type you create, set its `mcp_server_url` to the same URL as the agent's `mcp_servers` entry, because the API matches the two by URL alone.